**Can I limit where people move a Claude Code session with `/cd`, or turn that command off?**

Yes, both are possible with `Cd` permission rules. The `/cd <path>` command moves a Claude Code session to a different primary working directory, and `Cd` rules let you restrict its targets or disable them. This control is worth knowing about because a move does more than change location: from v2.1.246, Claude Code immediately applies the destination's project settings, including its permission rules and hooks, as well as its skills, subagents, and MCP servers. Look for the rule under the name `Cd`, with a capital C and no slash.